**`tags.claude_apps[<your tag key>]` as a `group_by` value**

Passing `tags.claude_apps[<your tag key>]` in `group_by` tells the Usage and Cost Analytics API to count chat and session tags as well as project tags in a cost report. The bracketed key belongs to your organization, so replace it with your own. Leave `claude_apps` exactly as it is. For a tag whose key is `cost_code`, the Python SDK argument is:

```python
group_by=["tags.claude_apps[cost_code]"]
```

These reports are in beta for eligible Claude Enterprise organizations.